Vault secrets in self-hosted Claude Managed Agents are not removed from MCP tool results. If an MCP server repeats a secret stored in a vault, even as a simple echo, the secret stays in the result. Agent identity tokens, the short-lived JWTs that name an agent, are treated differently: the Managed Agents server replaces a simple echo of one with `[agent token removed]`.